**Q: I've run API platforms for years, so I'll ask the practical question: what kinds of policy can the MuleSoft MCP server enforce, and does it apply to infrastructure we already have?**

Policy enforcement belongs to the Govern feature of the MuleSoft MCP (Model Context Protocol) server. MuleSoft's listing in the Claude marketplace says Govern applies and enforces policies across an organization's full landscape, and it gives three examples: detection of PII (personally identifiable information), semantic routing and token controls. The listing introduces these with "including," so they are examples and not a closed list. On your second point, the listing states that Govern is "for the infrastructure you already run."